An internal investigator has been handed a review that his company runs in Epiq AI. He knows what he wants to find out, but he would rather ask in ordinary sentences than learn how to build formal searches.

The Epiq AI plugin in the Claude marketplace fits that preference. Its listing says users can "Discover and analyze key information and documents using natural language queries." A natural language query is a request written the way a person would speak or write it, such as asking for documents about a particular contract. The listing covers both finding material and analyzing it. The plugin surfaces Epiq AI project and matter information directly in Claude, so he types his questions there. Among its tools are `search_documents` and `search_entities`.